**Does closing a matter remove its row from `_log.yaml`?**

No. The matter-close skill in Anthropic's litigation-legal plugin keeps the row in the matter log, retains all of its existing fields, and sets these:

```yaml
status: closed
closed: [YYYY-MM-DD]
outcome: [resolution-type]
final_cost: [dollar amount]
last_updated: [today]   # close is the last touch; record it
```

The matter's folder at `~/.claude/plugins/config/claude-for-legal/litigation-legal/matters/[slug]/` stays in place too. What changes is visibility: `/portfolio-status` filters the closed matter out of active rollups.